**How to fix shared definitions before translating many files**

The steps below follow four amendments that the run1-toml difference report proposed after comparing a rulebook-based TypeScript port of toml 0.10.2's `encoder.py` (Translation A) with a scratch baseline (Translation B). The report is preserved in Anthropic's code-migration-kit-with-claude-code repository.

1. **Define `isTable` positively and give it a home.** The inventory had described tables by listing what they are not. Amendment 6 proposed replacing that exclusion list with the check below, which the report called the faithful image of Python's `isinstance(x, dict)`. It also asked for a home module, since the semantics had been specified but the location had not.

```ts
Object.getPrototypeOf(v) === Object.prototype || proto === null
```

2. **Specify `_py_type` once.** Amendment 5 proposed that Python's type-keyed dispatch dicts (`{type: fn}`) map to `Map<string|Function, fn>`, keyed by the tags `'str' | 'bool' | 'int' | 'float' | 'list'` and by constructor references for classes. `_py_type` supplies the tags as a shared, spec'd helper. Subclasses that mutate the table, numpy and CommentValue, rely on this arrangement.

3. **Share one `_repr`.** A wrote `_repr` to emulate Python's `%r`. Amendment 10 proposed canonizing it as a test-vectored helper made of quote-selection rules and an escape table, with the control-character vectors verified in the report as its fixtures. The goal was to keep fan-out files from working out CPython repr semantics separately.

4. **Write down the exception mapping.** Amendment 8 proposed an exceptions row in rulebook section S2 turning encoder-side `ValueError` and `TypeError` into `Error` and `TypeError`. Messages stay byte-identical, such as `"You can only dump an object to a file descriptor"`, because they belong to the parity surface. A had improvised this mapping on two occasions.